**Claude Tag access toggle and automated posts**

The Claude Tag access toggle, labeled **Restrict to roles with Claude Tag access** on Enterprise and **Restrict to your organization** on Team, covers messages that people send themselves. It does not extend to posts from Slack apps, bots, or workflows. With the toggle on, Claude can still reply to an app, bot, or workflow post that includes `@Claude`.